Claude Opus 5 doesn't fall back to a less capable model on biology, chemistry or life-sciences questions. For these topics it uses safeguards similar to those of Claude Opus 4.8. The reason lies in its capability level. Opus 5 improves on Opus 4.8 in biology, but it is not as capable as Claude Fable 5 at real-world, long-horizon tasks for novel research discoveries that could lead to significant risk.